**Q: One particular async Claude stream in my Java service should run on a small pool of my own. Do I need to build a second client for it?**

There is no need, and the Anthropic Java SDK advises against creating more than one client per application. `subscribe()` accepts an `Executor` as its second argument, which replaces the client's default cached thread pool for that stream's handler:

```java
import java.util.concurrent.Executor;
import java.util.concurrent.Executors;

Executor executor = Executors.newFixedThreadPool(4);
client.async().messages().createStreaming(params).subscribe(
    chunk -> IO.println(chunk), executor
);
```

`client` is your existing `AnthropicClient` and `params` is a `MessageCreateParams`; swap `IO.println` for `System.out.println` before JDK 25. If you want a custom executor for the client as a whole, the builder method `streamHandlerExecutor` covers that case.